GPQA Diamond, a 198-question benchmark, showed what an unused advisor costs. Anthropic gave Claude Haiku 5.5 and Claude Sonnet 5.5 a Claude Opus 5.5 advisor through the advisor tool (beta), with each executor model at its default effort: `medium` for Haiku 5.5 and `high` for Sonnet 5.5. No system prompt asked them to consult, and across two runs each, neither did on any question. Scores stayed within run-to-run noise of each model alone. Cost per question rose 12% for Haiku 5.5 and 25% for Sonnet 5.5.